A contractor joins a coworking-space company to build a room-booking agent that will run on the company's own servers. He opens the Claude Platform documentation for self-hosted Claude Managed Agents and learns that access has to be requested. His manager believes that the company arranged it last quarter.

Which route he takes depends on whether she remembers correctly. If he belongs to a Claude Console organization that already has access, he signs in to the Claude Console at `https://platform.claude.com`, switches to that organization, and reloads the documentation page.

If none of his organizations has access, the request for self-hosted Claude Managed Agents goes to the company's Anthropic account team.